**How to run the CAM path in quote-build**

The CAM path is the method by which the quote-build skill of the Claude for Manufacturing plugin times operations from toolpaths generated in Fusion.

**Prerequisites.** All three must hold:

- Fusion is connected with its Manufacturing workspace.
- A confirmed geometry estimate has a `document_ref`.
- Cutting data exists in the Plant context (the plant's settings block) or as a named Fusion tool library.

Read `design-space-explore/reference/cad-adapter.md` before the first connector call; it covers the calls and the behaviors that break them. Without Fusion Manufacturing, only the formula-based feature path runs, and the internal sheet says so.

**Procedure.**

1. List bodies and sketches. Anything missing from the estimate's `bodies_after` / `sketches_after` fails the step. Run this integrity check again after the CAM step.
2. Build one setup for each `setups` row, setting stock and stock-to-leave explicitly. Create operations in `op_seq` order, since they cannot be reordered.
3. Record each op's `cutting_data_basis`: `plant_library` for the Plant context table or the named tool library, `estimator_entered` for values the estimator typed in this run (recorded), or `fusion_default`. The last drops the op to rung 4 (first principles) with the label "library defaults, not plant data". Set the tool first and the feeds last, then read them back.
4. Generate toolpaths and poll `isGenerating` / `hasToolpath`. Clear an existing toolpath before regenerating.
5. Read the toolpath points and compare them with the op's intended region. `isToolpathValid` is necessary but not sufficient, because a valid toolpath has cut the wrong region before. Record points read, points inside the region, and pass or fail. Do not time a failed op.
6. Read machining time per op and add tool changes from the plant's `Tool change min`.